Screenshots for an onboarding guide at a pet-sitting marketplace were meant to show plain text. When the writer ran `ant models list` in her terminal, though, an interactive view appeared and nothing was printed.

This is how the Anthropic CLI (`ant`), the shell client for the Claude API, treats list and retrieve commands at a terminal. With no `--format` flag, they open `explore`, an interactive TUI (terminal user interface). In versions before `ant` 2.17.0, `stream` commands opened it as well.

Naming a format gives her printed output:

```sh
ant models list --format json
```

The flag matters for more than appearance. On lists and streams, `explore` ignores `--transform`, `-r` and `--max-items`, so a guide that teaches those flags on a list should include `--format json` in its examples.